**Q: On Microsoft Foundry, I'm assuming there's a grace period after accepting the ZDR terms to move out customers who aren't eligible. How long is it?**

Don't count on one. On Microsoft Foundry, zero data retention (ZDR) can cover the whole Azure subscription, and it can turn on at any time after you accept the Platform Zero Data Retention terms. The same holds for an AWS account on Amazon Bedrock and for a project on Claude Models on Google Cloud (Google managed). If ineligible end customers (your platform's customers) already use the covered models there, move their traffic before you accept. If you have already accepted, move it right away. One exception exists: when Anthropic has given you a later date for a specific model, you can move that model's traffic by that date.